**Code review: PR adds a call to `user_usage_report`**

*A colleague's new service fetches token usage from `user_usage_report` under `/v1/organizations/analytics/`. Approve or push back?*

Push back. That endpoint is one of four legacy report endpoints in the Claude Enterprise Analytics API: `usage_report`, `cost_report`, `user_usage_report`, and `user_cost_report`. They remain supported, so the call isn't broken, but new integrations should get token usage and cost data from the Usage and Cost Analytics API. It serves both Claude Console and Claude Enterprise organizations, and an Analytics API key works with it. If the same pull request calls other Claude Enterprise Analytics API endpoints, such as those for user activity or active-user summaries, those calls are fine, because only the four report endpoints are legacy.